Streaming and an automatic tool use loop can be combined in a Go program that calls the Claude API, so wanting streamed output is no reason to give up the SDK's beta tool runner. Two names are involved. The runner is constructed with `NewToolRunnerStreaming()` in place of `NewToolRunner`, and the program then iterates over it with `AllStreaming()`.